An empty issue queue, a design doc whose acceptance criteria all hold, modules that each fit under a size budget after a large file is split, and an API migration where every call site compiles and tests pass have something in common. Each is the end of a substantial job, and each can be verified. Work of that shape is what Claude Code's `/goal` command is for: you give the end state as the condition, and Claude continues across turns until it is reached.